With budget for just one or two eval probes, a Claude migration cannot explore much of the grid of models and effort levels. If the round-0 diagnostic also returns the reading "exception class", the developer may knowingly give up the chance of finding an inversion, meaning a higher tier that costs less. The probe then goes directly to the same-tier successor, the newer model in the tier already in use, at low effort.